"Make your own" is an option on Claude's Explore page that gives a user a private copy of a coworker's artifact, which is something made by describing it to Claude. After choosing it, the user tells Claude what should be different. Anthropic's example is a task tracker: the maker's team can use it as is, while another team may need different stages or approvals. Explore also lets a user who likes an artifact see what else its creator has shared.